**Design note: a history of Bundle attachments per Slack channel**

**Goal.** Our internal dashboard shows which Claude Tag Bundles were attached to each Slack channel over time. We manage Claude Tag in claude.ai and with the Claude Tag API, a beta available only to Claude Enterprise organizations.

**One data path.** We query the Activity Feed once rather than tracking the two interfaces separately, because a change records the same events whichever one made it. Replacing a secret is among a few exceptions, and the dashboard does not display secret replacements.

**Coverage.** Recording depends on the Compliance API being on for the organization. The dashboard marks the time before it was first turned on, and any time it was off, as unknown. It also cannot serve as a request log. `GET` requests leave no event, nor do requests refused before anything is stored, nor requests that change nothing unless they send a secret.

**Channel identity.** Events use an agent ID with the `cagt_` prefix for a channel or workspace, and no Claude Tag API response includes it. We build a lookup table from `ccr_agent_slack_binding_created` events, mapping `agent_id` to `slack_team_id` and `slack_channel_id`, the latter empty for a workspace. If the feed recorded no binding event, the row shows the raw agent ID.

**Removal.** On `ccr_agent_deleted` for a channel, we close every open attachment for it. Removing a channel detaches its Bundles without an event for each one, so waiting for detach events would leave stale rows.

**Attribution.** For changes made with the API, we display the `apikey_` ID of the Enterprise Admin API key, which the event's `api_actor` carries.